**Q: For an API key in my MCPB manifest I just add `"secret": true`, right?**

No, the property is called `sensitive`. A `secret` field doesn't exist in schema v0.4 of MCPB, the format that bundles a local stdio MCP server for installation. On an entry in `user_config`, the block of install-time settings, `"sensitive": true` stores the value in the OS keychain and masks it in the UI. An API key setting is written like this:

```json
"apiKey": {
  "type": "string",
  "title": "API Key",
  "description": "Your service API key. Stored encrypted.",
  "sensitive": true,
  "required": true
}
```

The `required` line is a separate property that blocks the install until the user enters a value.